"Which workspace does this token belong to?" asks an engineer porting a hardware-store chain's DIY advisor to Amazon Bedrock. The advisor resends Claude's refused requests to another model and relies on a token from the refusal to lower the bill.

The feature is fallback credit, which bills that retry at cache read prices when it sends the refusal's `fallback_credit_token`. Amazon Bedrock, including bedrock-runtime, has no workspaces, so the token is bound to the caller identity. The same holds on Claude Models on Google Cloud (Google managed).

Fallback credit is in beta (header `fallback-credit-2026-07-01`) on those platforms. It is also in beta on the Claude API, Claude Platform on AWS, Claude Models on Google Cloud (Anthropic managed) and Microsoft Foundry.